**Q: My system prompt keeps getting longer as I iterate on it against my eval. Every addition seems sensible, but the whole thing feels bloated. How do I stop that?**

Run a de-fluff pass on each proposed change before you apply it. When you hill-climb a Claude-powered app (run a fixed eval, read the failures, change something, run again), strip three kinds of text from the change: platitudes, restatements of default behavior, and advice with no operational content. "Be careful" and "think step by step" are typical examples of that last kind.

Do it every round rather than as an occasional cleanup. Fluff accumulates one reasonable-sounding sentence at a time, which is exactly why each of your additions looked fine when you made it.